**Beginner question: to tweak one field on a Managed Agents agent, do I resend the whole config? And does the edit bump the version?**

Send only what you want changed. In Claude Managed Agents (beta), an update keeps the stored value of any field you leave out. This Python SDK call changes the description and nothing else:

```python
updated_agent = client.beta.agents.update(
    agent.id,
    version=agent.version,
    description="Writes and reviews code.",
)
```

Agents are versioned configurations, and an update that changes the configuration produces a new version. An update that changes nothing creates no version and returns the existing one. Archived agents are off limits: the API rejects any update to them.